Users can trust that their agents won't surprise them by going beyond what they ask, according to Arnab Bose, Chief Product Officer at Asana. He attributed this to advances in instruction following that Asana, an early adopter, had seen in more recent Claude models, which attend to detail and carry out a customer request exactly and no further. The agents in question are Asana AI Teammates, launched on Claude Opus 4.6.